# Code Review Briefing: Events, Campaign Mode, and Security in Zoom Contact Center Integrations

This briefing turns guidance from the partner-built Zoom plugin for Claude into questions that a reviewer can ask of a Zoom Contact Center integration. The guidance comes from the plugin's "Contact Center Architecture and Lifecycle" document.

## Event handling

The plugin's event-driven contract sets the expectations here.

- Does the code rely on polling as its primary strategy? The contract says it should not.
- Does it subscribe to events early?
- Are the handlers idempotent, so that running one again for the same event changes nothing further?
- Do repeated events, or events that arrive out of order, get handled safely?

## Campaign Mode

Where the integration chooses its channel from fetched campaigns, compare it with the plugin's Campaign Mode pattern.

- Are campaigns fetched with the campaign API key?
- Is the channel picked from `translatedCampaignChannels`?
- Is the channel item created with `useCampaignMode=true` before the service UI is launched?
- When the integration switches channels, does it release conflicting channel services?

## Security and identity

Each rule in this group has a condition, and the review should check the condition first.

- For Contact Center app scenarios, does the code refresh user and session identity through explicit paths, namely `authorize` and `getAppContext`?
- For PWA (progressive web app) flows, does any code depend on the `x-zoom-app-context` header? The plugin says such flows should not depend on it.
- Are OAuth and app context decryption handled on the backend? The plugin recommends the backend for both "where possible," so a frontend implementation is a reason to ask whether the work could move to the backend.